# Removing a workspace from a telemetry destination's list in the Claude API

In the Claude API, a telemetry destination is a place that receives spans from an organization's workspaces. A destination can carry a workspace list that determines whose spans it receives. The Remove a Telemetry Destination Workspace endpoint takes a single entry off that list:

```
DELETE /v1/organizations/telemetry_destinations/{destination_id}/workspaces/{workspace_id}
```

Both values in braces are string path parameters. The first, `destination_id`, identifies the destination and has the form `tdst_...`. The second, `workspace_id`, identifies the workspace to take off the list and has the form `wrkspc_...`. Each call removes one workspace.

What the removal does to the flow of spans depends on the kind of list the destination has. Under `include`, the removed workspace's spans stop going to the destination. Under `exclude`, the result is the reverse: once the workspace is off the list, its spans start going to the destination. The same DELETE request can therefore switch delivery off or on.

Archiving a workspace does not block the operation. An archived workspace can be removed from a destination's list through the same endpoint.

A successful call returns status 200 with a `DeletedTelemetryDestinationWorkspace` object, which confirms that the workspace was removed from the destination's list. The object has three fields. The `type` field holds the string `"telemetry_destination_workspace_deleted"`. The `telemetry_destination_id` field holds the destination's `tdst_...` ID, and `workspace_id` holds the `wrkspc_...` ID of the workspace that was removed. The response names the destination `telemetry_destination_id`, while the path parameter for the same value is called `destination_id`.